A school district's payroll clerk hears that colleagues elsewhere are checking leave balances and org charts from inside Claude, and she wants the same for her office. The district runs its HR on UKG. She asks how far along the integration is and who is able to request it.

The product in question is UKG Bryte, a plugin in the Claude marketplace that brings an organization's UKG HR and workforce data into Claude. UKG Bryte is in Beta Early Access, and UKG customer administrators can apply for access. The clerk's practical step is to find the person who administers UKG for the district and ask them to apply. With access, staff use the plugin with their own UKG sign-in and see only what their UKG permissions allow.